A state-registered adviser, under the SEC compliance checklist in Anthropic's Claude for Financial Advisors plugin (rules as of July 2026), is subject to Section 206, and the state's own advertising rule governs its advertising. The checks drawn from the Marketing Rule, Rule 206(4)-1, therefore run only as a proxy, and the CCO (chief compliance officer) should check the state's rule. A broker-dealer-only firm is treated differently: FINRA 2210 and Reg BI govern it, while the Marketing Rule's checks and Section 206 are not applicable.